**Questions and answers: reaching bioRxiv and medRxiv from Claude**

*Which listing in the Claude marketplace gives Claude access to biology and medicine preprints?*

The one titled "bioRxiv" on claude.com. Its description calls it the bioRxiv Connector, and it gives Claude access to two preprint servers, bioRxiv and medRxiv.

*Is medRxiv included even though the title says only "bioRxiv"?*

Yes. The listing summarizes the connector as "Access bioRxiv and medRxiv preprint data", so both servers are reached through the same connector.

*What kind of papers do those servers hold?*

They host research papers in the biological and medical sciences. These papers are preprints, which means that they were posted before peer review.

*How many tools does the connector provide, and what are they called?*

There are eight. In the order that the marketplace listing gives them, they are:

1. `search_biorxiv_publications`
2. `search_by_funder`
3. `get_categories`
4. `get_preprint`
5. `search_published_articles`
6. `search_publisher_articles`
7. `search_preprints`
8. `get_content_statistics`

*Are the fifth and sixth entries the same tool?*

No. One name contains "published" and the other contains "publisher", and the bioRxiv Connector lists them as two distinct tools.

*Where is the connector added?*

Its marketplace page, https://claude.com/marketplace/plugins/biorxiv-connector, carries an "Add to Claude" link that opens in a new tab.